A reading interventionist wants a narrow lesson on one decoding skill. The standard that the lookup finds is broad and has several smaller pieces under it, so she wonders which level her plan will target.

In the Learning Commons Knowledge Graph, the tool `find_standard_statement` looks up academic standards. When a standard it returns has children, those children come back in that standard's `subStandards` array. The `k12-lesson-plan-creation` skill, in the GitHub repository anthropics/k12-teacher-skills, doesn't fix the level in advance. It tells Claude to use whichever is most relevant to the user's request, either the standard itself or one of its sub-standards. For the interventionist's narrow goal, a matching entry in `subStandards` could be the most relevant choice, while a request covering the whole broad skill could point to the parent standard.